`Couldn't check with claude.ai` comes from `claude mcp add --web`, the Claude Code command that adds a remote MCP server to claude.ai as a connector. Unless the message starts with `Stopped waiting`, the command continues and keeps trying. If it keeps failing, check your network or run `claude auth login`, then run the command again. After `Claude Code can't read your claude.ai connectors, so it won't check again`, the command continues but stops checking. Press Enter to retry, and if that fails too, run `claude auth login` and rerun the command.